Inheriting someone else's configuration raises questions. A developer has taken over a market research summarizer on self-hosted Claude Managed Agents, and the handoff note promises 128 background agents plus 128 ordinary turns per server. Before she plans a large survey analysis around those numbers, she should check one setting.

The background agents come from dynamic workflows, a beta feature where an agent writes a script that starts many agents and merges what they return. Each server runs up to 128 of these workflow agents at once, in addition to 128 other turns, when `scheduler.max_concurrent_turns` is at its default value. The figures are tied to that default.

If her predecessor left the setting alone, the note is accurate. If the setting was changed, the condition behind the 128 and 128 no longer holds, and she shouldn't rely on those numbers for this deployment.